**Latest version, specific version, or adjusted copy: choosing an agent for a session**

A developer starting a session in the Claude Managed Agents beta may want whichever agent version is newest, one particular version, or the agent with some settings changed for that session only. CreateSession covers all three through its `agent` field. For the newest version, pass the ID as a string, such as `"agent_abc123"`. To select a version, pass `{type: "agent", id, version}`. Session-local changes use `{type: "agent_with_overrides", id, version?, ...}`, where `version` may be left out.

```json
{
  "agent": { "type": "agent", "id": "agent_abc123", "version": 4 },
  "environment_id": "env_abc123"
}
```